create-verification-skill is one of the items included in the E2e plugin from the Claude plugin marketplace. According to the plugin's listing, it generates two things on top of e2e: a project-local skill named on the pattern verify-<app>, and a feature map. These are meant to let any coding agent launch the app, run a smoke doctor check, exercise features over e2e mcp or tests, and keep evidence.